Taking a whole sales segment from the first signal to a closed order is the aim of an agentic system that was still under construction when Anthropic's Q&A with its builder appeared on June 25, 2026. The builder is Cox Communications. Eric Pace, who heads AI there, ranked the project as the team's most ambitious and said it sits on top of Cox's existing Claude-backed multi-agent systems for marketing and sales.